**Decision guide: which server command to give the Python MCP tutorial client**

The Python client from the Model Context Protocol (MCP) tutorial has no fixed list of servers. It takes whatever command starts a stdio server, arguments included, runs it as a subprocess, and lists the server's tools after connecting. An interactive chat with Claude follows. Your task is to write that command after `uv run client.py`.

**Is the server built for Node.js?** Point `node` at the built file:

```bash
uv run client.py node /path/to/build/index.js
```

**Is it a Python server set up as a `uv` project?** Follow the pattern `uv --directory <folder> run <file>`, which makes the server run with its own dependencies:

```bash
uv run client.py uv --directory /path/to/server run server.py
```

**Relative or absolute path?** A relative folder such as `./weather` is valid. Change to an absolute path when the relative one isn't working.

**Are you on Windows?** Write `C:/projects/weather` with forward slashes, or escape each backslash as in `C:\\projects\\weather`.

**Did the launch fail?** Before changing anything in the client, run the server command by itself and confirm that the server starts. The error text then narrows the cause:

- `FileNotFoundError` concerns the first word of the command. Confirm that `uv` or `node` is available on the machine.
- `Connection closed` directs attention to the server. Recheck its path and run its command directly to learn whether it comes up at all.